Priya is building a recipe-suggestion app on her own and has just created a Claude Console account. She expected to enter a card and get a bill later, the way she does with her phone, and she wants to know when money actually changes hands.

For the Claude API, the playground and Claude Code used through a Claude Console account, there are two billing models. Most organizations pay with prepaid usage credits, which they buy before making calls. The other model is monthly billing, and it is for organizations that have an invoicing arrangement, set up through Anthropic's Sales team. Priya has no such arrangement, so she pays with prepaid credits: she buys them first, and her API calls, playground sessions and Claude Code work through that Console account are then charged against them.